**Meeting Notes: How Deep to Audit the Translation Eval**

*Topic.* The eval that ranks prompts for our Claude API translation feature has grown to 2,000 cases. We needed a plan for checking them.

*Discussion.* Wen has read the harness and grader code in full and proposed doing the same with the cases. The group agreed that this works for code but not for a set of this size, and adopted the three-tier approach: a script over every case, a close read of twenty to fifty sampled cases, and an LLM auditor with one call per case, which suits sets beyond a few hundred items.

Omar outlined the auditor. Every case goes to a model in an isolated call with a tight prompt, and the structured verdicts are aggregated afterwards. The template opens with these slots, to be renamed for our schema:

```
PROMPT:
{prompt}

REFERENCE ANSWER:
{gold}

GRADER BEHAVIOUR:
{grader_description}
```

Cost scales with the set, so about 2,000 cheap-model calls. Omar will bring a dollar estimate and get approval before running it.

Wen asked whether the auditor removes the need for people to read cases. It does not. Human eyes on a handful of raw cases catch things no checklist does.

Hana raised the forty very short cases she had marked as errors. Their author, Luis, explained that they are interface button labels, included on purpose. We noted that an eval's author almost always has context of this kind.

*Decisions.*
1. Run tiers 1 and 2 now, and tier 3 after cost approval.
2. Luis reads a handful of raw cases himself.
3. Audit findings are written as observations and suggestions.